Session threads are the per-agent threads of a multiagent session in Claude Managed Agents, where they are always on. They are in beta on every model and require the beta header `managed-agents-2026-04-01`. Four platforms offer them, each with beta status: the Claude API, Amazon Bedrock, Claude Platform on AWS, and Claude Models on Google Cloud (Anthropic managed).